A developer has spent an hour adding prefixes and date suffixes to a model name. Her greeting-card verse generator, a TypeScript app on Claude Models on Google Cloud (Anthropic managed), gets a 404 `not_found_error` for `claude-sonnet-5-6`, and she suspects that Google wants a different spelling.

The spelling was right to begin with. Model IDs on this platform are the Claude API's, with no prefix and no `@` date separator. A 404 `not_found_error` for a model means that the organization doesn't have access to that model, and the remedy is to use another one. She can try `claude-opus-5-6`, which works only if the organization has access to it.

A 403 calls for different checks: whether `claude.googleapis.com` is enabled on the project, and whether the caller has `roles/claude.user` or `roles/claude.admin`.